Two engineering managers at a travel startup disagree. Kwame wants small changes to merge without waiting on a colleague, while Ilse wants a second human on everything. They need a written rule for each of their GitHub repositories.

Claude Approvals, a check on GitHub pull requests that reports who still has to approve, takes that rule from a policy file, `.claude/approvals.yml`, which sets who has to approve a pull request. For a first policy, the deciding question is whether Claude can approve, and each answer has a starter policy to copy:

- **Let Claude approve when Code Review passes** suits Kwame. A pull request that passes Claude's review usually needs only its author.
- **Keep two people on each change** suits Ilse. A pull request usually needs one person besides the author, and Claude only comments.

Both start in observe mode, and both require two people on changes under `.claude/`.